**Code review: a Python session monitor for Claude Managed Agents**

The submitted code follows a coordinator agent that delegates to subagents and writes `unit_plan.md`. `BETAS` is `["managed-agents-2026-04-01"]`.

```python
with client.beta.sessions.events.stream(session.id, betas=BETAS) as stream:
    for ev in stream:
        if ev.type == "agent.tool_use" and ev.name == "write":
            plan = ev.input["content"]
        elif ev.type == "session.status_idle" and ev.stop_reason.type == "end_turn":
            break
```

**Blocking: the exit condition can hang.** An idle session whose stop reason isn't `end_turn` may be waiting on a tool confirmation or may be out of retries. Break on any `session.status_idle` and log the reason.

**Blocking: no handling of termination.** An unrecoverable session error should end the loop, and here the stream stays open. Add a branch for `session.status_terminated`. Loops over a child thread's stream need the equivalent, `session.thread_status_terminated`.

```python
        elif ev.type == "session.status_terminated":
            break
        elif ev.type == "session.status_idle":
            if ev.stop_reason.type != "end_turn":
                print("idle without end_turn:", ev.stop_reason.type)
            break
```

**Requested: nothing is shown live.** Pass `event_deltas=["agent.message"]` to the stream call and build a preview snapshot from `event_start`, `event_delta` and `agent.message`. Subagent text previews only on the subagent's own stream, so on each `session.thread_created` start a `threading.Thread` that streams `ev.session_thread_id`. Thread-stream deltas need `anthropic>=0.118.0`.

**Requested: `plan` may hold the wrong file.** The code keeps any `write`, whatever its target. After the run, iterate `client.beta.sessions.events.list(session.id, limit=1000, betas=BETAS)` and keep `ev.input["content"]` from the last `write` whose `file_path` ends in `unit_plan.md`. This works only while the agent rewrites the file whole. If it ever patches with `edit`, read the file itself.